**Output format of the git-caching Claude Code status line**

`[MODEL] 📁 DIR | 🌿 BRANCH +STAGED ~MODIFIED` is the line that Claude Code's git-caching status line example prints when its cache holds a branch. With no cached branch, the output is only `[MODEL] 📁 DIR`. The model is `model.display_name` from the JSON input on stdin, and the directory is the base name of `workspace.current_dir`. In Bash:

```bash
MODEL=$(echo "$input" | jq -r '.model.display_name')
DIR=$(echo "$input" | jq -r '.workspace.current_dir')

if [ -n "$BRANCH" ]; then
    echo "[$MODEL] 📁 ${DIR##*/} | 🌿 $BRANCH +$STAGED ~$MODIFIED"
else
    echo "[$MODEL] 📁 ${DIR##*/}"
fi
```